**Engineers on Bedrock are missing from the numbers**

*Our platform team uses Claude Code all day, but it runs through Amazon Bedrock. I can't find that work when I query the Claude Enterprise Analytics API. Should I wait for the data to catch up?*

Waiting won't make it appear. The Claude Enterprise Analytics API, which reports engagement, adoption, and cost data for Claude Enterprise organizations, does not return Claude Code activity for usage that goes through Amazon Bedrock. This is a known limitation, separate from the normal lag before a day's data becomes available.

If some of your developers use Claude Code through Amazon Bedrock, Claude Code figures from this API leave out that usage, so label any adoption report accordingly.